Silent data loss is a risk when company names are looked up in S&P Global data, because the identifier system that maps names to legal entities has known failure modes that return empty results, even though it handles most companies well. That is the account given in funding-digest, a skill of the S&P Global plugin in Anthropic's anthropics/financial-services repository. To guard against the problem, the skill lays out entity-resolution and tool-robustness rules that apply across its entire workflow.